Render's connector in the Claude marketplace is the company's official MCP server, a server that offers named tools for AI apps and agents to call. With it, those apps and agents can create, deploy and manage a user's Render cloud infrastructure through natural language. The marketplace listing, titled simply "Render", carries an "Add to Claude" option for adding the connector.